**When a Zoom integration needs several skills from the Zoom plugin, I figured the order doesn't matter as long as they all get used. True?**

No, the order is specified. The routing reference in the partner-built Zoom plugin for Claude, in the anthropics/knowledge-work-plugins repository, says to execute skills in this sequence:

```
zoom-general -> auth -> core product -> events/media
```

`zoom-general` is the triage skill and runs first, classifying the query. Auth comes second; the reference routes auth and scopes to `zoom-oauth`. The core product stage is third. Events and media come last; for those, the reference routes event delivery to `zoom-webhooks` or `zoom-websockets`, and live media or transcripts to `zoom-rtms`.